**How many workspaces can customer traffic end up in?**

*Asked by an architect:* Drawing our system diagram for offering Enterprise Frontier Safeguards (EFS) on Claude Platform. How many destinations do I draw for customer requests, and what decides between them?

*Answer:* Draw four. The choice depends on the customer's program and on who holds the bucket:

- **You hold the customer's bucket:** the workspace with EFS on.
- **The customer holds their own bucket:** that customer's linked workspace.
- **The customer gets zero data retention (ZDR) instead of EFS:** the workspace for ZDR traffic.
- **The customer has neither EFS nor ZDR:** the workspace without EFS.

Requests for your own use sit outside these four. They go through your internal organization with no user profile ID. Never send protected health information to a workspace with EFS on.